**Building a terminal chatbot in async Python. How do I get the typewriter effect, where Claude's words show up bit by bit?**

Use the streaming helper on the Anthropic Python SDK's async client. Open `client.messages.stream(...)` with `async with`, then loop over `stream.text_stream`, which yields the reply's text as it arrives:

```python
import asyncio
from anthropic import AsyncAnthropic

client = AsyncAnthropic()


async def main() -> None:
    async with client.messages.stream(
        max_tokens=1024,
        messages=[{"role": "user", "content": "Say hello there!"}],
        model="claude-opus-5-6",
    ) as stream:
        async for text in stream.text_stream:
            print(text, end="", flush=True)
        print()


asyncio.run(main())
```

Passing `end=""` keeps the pieces on one line, and `flush=True` pushes each piece to the terminal right away. The bare `print()` adds a newline when the stream finishes.